**Get Session Resource URL on Claude Platform on AWS**

On Claude Platform on AWS, the beta Managed Agents endpoint Get Session Resource uses a host that includes the AWS region. The path after the host matches the direct Claude API path:

```
https://aws-external-anthropic.$AWS_REGION.api.aws/v1/sessions/$SESSION_ID/resources/$RESOURCE_ID
```

The AWS example sends `anthropic-version: 2026-10-21` and `anthropic-beta: managed-agents-2026-04-01`, the same two header values as the example for `api.anthropic.com`.